The developer of a recipe-planning app for catering firms is writing help text and wants to say when a customer will hear from Anthropic about a disconnection. A customer has also asked whether the notice reveals which colleague disconnected the app.

In Linked billing, the beta Claude Platform OAuth feature that lets an app bill Claude API usage to a customer's Claude organization, just two kinds of ending trigger an email. One is the customer unlinking the app; that message does not name the person who did it. The other is the app's back end ending the connection through the API. In both cases the recipients are the customer's members with the Admin or Billing role, and the email links to the customer's Linked platforms page. Every other way that a connection ends is silent. Even for these two, Anthropic doesn't guarantee that the email is sent or delivered.